"Automatic PR Code Review" is the first solution in the Claude Code Action solutions guide (`docs/solutions.md` in anthropics/claude-code-action). It is meant for automatically reviewing every pull request that is opened or updated in a repository. One limit applies: the action skips pull requests that come from forks unless `allow_fork_prs` is `true`.